**Manifest review: a Kubernetes pod spec for Claude API federation**

A developer submits this draft for a pod that will authenticate to the Claude API through Workload Identity Federation (WIF). Its federation rule expects the audience `https://api.anthropic.com` and covers two workspaces.

```yaml
spec:
  serviceAccountName: inference-worker
  volumes:
    - name: anthropic-token
      projected:
        sources:
          - serviceAccountToken:
              expirationSeconds: 600
              path: token
  containers:
    - name: app
      image: your-registry/inference-worker:latest
      env:
        - name: ANTHROPIC_IDENTITY_TOKEN_FILE
          value: /var/run/secrets/anthropic.com
        - name: ANTHROPIC_FEDERATION_RULE_ID
          value: fdrl_...
        - name: ANTHROPIC_ORGANIZATION_ID
          value: 00000000-0000-0000-0000-000000000000
        - name: ANTHROPIC_SERVICE_ACCOUNT_ID
          value: svac_...
      volumeMounts:
        - name: anthropic-token
          mountPath: /var/run/secrets/anthropic.com
```

**Missing audience.** Add `audience: https://api.anthropic.com` under `serviceAccountToken`. The projected token's audience and lifetime must be the ones the rule expects.

**Wrong token path.** `ANTHROPIC_IDENTITY_TOKEN_FILE` names the directory. With `path: token`, the file is `/var/run/secrets/anthropic.com/token`.

**No workspace.** Because this rule spans multiple workspaces, `ANTHROPIC_WORKSPACE_ID` with a `wrkspc_...` value is required.

**Mount mode.** Set `readOnly: true` on the volume mount.

**Fine as written.** `expirationSeconds: 600` needs no refresh job, since the projection writes a new JWT to the mount path before that time elapses. The rule ID (`fdrl_...`), organization UUID and Anthropic service account ID (`svac_...`) are all present.

**To verify after the fixes.** Deployed in namespace `inference`, the pod receives a token with `sub: "system:serviceaccount:inference:inference-worker"`, following the pattern `system:serviceaccount:<namespace>:<service-account>`, and `aud: ["https://api.anthropic.com"]`.